**`with_options()` and `open_telemetry` in the Anthropic Python SDK**

`with_options()` returns a copy of the Anthropic Python SDK client, and it replaces the whole `open_telemetry` option, which holds the OpenTelemetry settings. When you use it to set a conversation ID, which links calls into one conversation, start from `client.open_telemetry`:

```python
message = client.with_options(
    open_telemetry={**client.open_telemetry, "conversation_id": "conv_42"}
).messages.create(
    model="claude-opus-5-6",
    max_tokens=1024,
    messages=[{"role": "user", "content": "Hello, Claude"}],
)
```

Unpacking the existing dictionary carries the client's current settings into the copy.